**Q: Chatty question, sorry! I named my Claude Managed Agents agent "My First Agent" while testing. I'd love to rename it, or maybe just blank the name for now. Is either allowed?**

Renaming is allowed, and blanking is not. The `name` parameter of the beta Update Agent endpoint (`POST /v1/agents/{agent_id}`) is the agent's human-readable name. It must be non-empty, it cannot be cleared, and its maximum length is 256.

A rename needs only this body:

```json
{
  "name": "Research Agent"
}
```

An empty string does not work here the way it does for `description`, where it clears the value. If you haven't picked a new name yet, omit `name` from your updates and the current one is preserved.